**Q: I'm new to Anthropic's single-agent-loop-kit and working through the Tamberwick Home support desk example. Once the diagnostics subagent has looked up a device's errors, what is it supposed to send back, and can it just include the raw log?**

It can't include the raw log. The prompt in `examples/support-desk/app/prompts/diagnostics.md` asks for three things about each error code: the code itself, what it means, and the fix. It then sets two limits in one sentence: "Keep it to five sentences and do not paste log lines." The report is therefore a short summary of five sentences at most, with no log lines copied in. Bear in mind that Tamberwick Home is made up and that this prompt belongs to `app/`, the "before" system left with gaps for auditing.